Reporters at a city newspaper keep asking their newsroom assistant things like "chart how rents moved this year in our six largest suburbs." Answering takes fresh numbers and real calculation, and the developer currently collects the figures by hand before prompting Claude.

On Claude Platform, the research agent pattern covers both halves by pairing two Anthropic-provided tools. Web search finds the sources. Code execution lets Claude write Python to process, tabulate or visualize what it found. The pairing suits questions that need up-to-date information together with nontrivial computation over it. Comparing this quarter's earnings across the top five cloud providers is another question of that kind. Declare both tools in the `tools` array of the Claude API request:

```json
{
  "tools": [
    { "type": "web_search_20260209", "name": "web_search" },
    { "type": "code_execution_20260521", "name": "code_execution" }
  ]
}
```